**Q: I heard assistant responses aren't sent to a standard custom OTEL collector, so emails that Claude drafts in Outlook stay out of it, right?**

No. Drafts are tool inputs, not response text. In Claude for Outlook, tool inputs sent to a custom OpenTelemetry collector can include drafted emails (the body, and any recipients and subject Claude sets) and drafted meeting invitations (title, attendees, time, location, and body). They can also include notes Claude saves to its scratchpad, which the add-in keeps on the user's device for later conversations. Those notes can name other people and give their email addresses. A collector delivered by an administrator-managed settings document receives tool inputs only if the administrator selected that content category.